The root-cause-capa skill, part of Anthropic's Claude for Manufacturing plugin, gives Claude a rule for ties: when two candidate root causes have equal support, present both. Claude is told not to break the tie artificially just to deliver a cleaner-looking answer. The skill treats a stated tie as a genuine finding, since it reports that the evidence currently available cannot separate the two and it names the test that could.